A new security lead at a translation service learns that her predecessor left a note on a control months ago. A save on the Security posture page in claude.ai is refused with a message that the page no longer shows the comment for her organization. She considers downloading the report or asking a developer to fetch the note with a script.

Neither route works. Some organizations cannot save attestation comments because of their data-handling settings. A comment saved before those settings applied stays stored with its attestation, but the page hides it. Nobody in the organization can read that comment on the page, in the report downloaded from the page, or through the Compliance API.

The comment still exists, so she should avoid actions that could delete it. She contacts the Anthropic account team, without retrying the save or clearing the attestation first.